**Q: No migration here. Our Claude app runs on a current-generation model, the prompt is dialed in, and I only want to shave the bill. Is lowering effort step by step enough?**

Nearly. What you describe is steady-state tuning, one of two cases where entering an eval-driven cost search from the bottom is defensible. Start at your current effort setting and sweep downward, running the eval at each level.

Always add one more run: the next model tier up at low effort. A sweep confined to your current tier never tests that combination, and it can turn out both cheaper and better, because measured cost bands of adjacent tiers overlap. After each model or effort change, recheck that prompt caching is still healthy.